Deduplicating citations by URL alone can collapse references to different passages. When the Claude Messages API cites two parts of one multi-block `search_result`, both citations repeat the same `source`, the same `title` and the same `search_result_index`, because those values belong to the result and not to a passage within it. What separates a citation of the rate limit block from a citation of the authentication block is its range in the `content` array and its quoted text: `start_block_index`, `end_block_index` and `cited_text`.